**Tutorial shows `api_key: "your-api-key"`. Is that the normal setup?**

*Brand new here. I saw this Ruby line for Claude and assumed everybody swaps their key in and commits it:*

```ruby
client = Anthropic::Client.new(api_key: "your-api-key")
```

That line is the exception. In the Anthropic Ruby SDK, the `api_key:` argument exists for the case where you must inject one specific key into the client. Outside that case, don't hardcode a key.

The default is the bare constructor, which is also the preferred form for local development:

```ruby
client = Anthropic::Client.new
```

It picks up `ANTHROPIC_API_KEY`, or `ANTHROPIC_AUTH_TOKEN`, or an `ant auth login` profile from your environment. Start with that version, and reach for `api_key:` only when your program has to choose exactly which key the client uses.